`line`, a field that the Claude Models API began returning on October 1, 2026, gave the model line for each model. Claude Opus 4.5 reported `opus`, and so did Claude Opus 4.6. The field was meant for grouping models with no need to parse their IDs. Code that reads it should allow for `null`, the value for a model that belongs to no line. It appeared in `GET /v1/models` and `GET /v1/models/{model_id}`.